# The bootstrap consent prompt in Claude Desktop third-party deployments

In a third-party (3P) deployment, Claude Desktop can fetch its configuration from a bootstrap server, found at a bootstrap URL. Some values that the server delivers wait for the user's approval in a one-time consent prompt. Two releases in August 2026 widened what that prompt covered.

**Sign-in targets.** Version 1.26832.0 (2026-08-06) brought the settings that decide where users sign in for inference under the prompt. These were the Azure AI Foundry Entra tenant and client, Bedrock IAM Identity Center, the Vertex OAuth client and workforce identity, and gateway OIDC.

**The gateway address.** Version 1.28929.0 (2026-08-11) added `inferenceGatewayBaseUrl`. The question appeared under two conditions: a bootstrap server delivered the address, and the bootstrap URL had not been set through device management. Each user was asked once at launch and again if the address later changed. Until the user chose Allow, the app made no connection to the gateway. Existing installs showed the prompt the first time they started that version.

**Accepting in advance.** An administrator could answer for everyone by setting `trustBootstrapDelivery` to `true`. For the sign-in settings, v1.26832.0 placed the key in the device-management profile. For the gateway address, v1.28929.0 named the device-management profile or the local configuration file.

**The key's name.** `trustBootstrapDelivery` started out as `trustBootstrapLocalExec`. Version 1.26832.0 renamed it because the key had come to cover sign-in targets as well as helper scripts and connectors. Profiles that still carried the earlier name continued to work.